The check `response.stop_reason != "tool_use"` is the exit test of a Python tool loop on the Claude API. While the value is `"tool_use"`, tool calls are waiting to be run and the loop carries on. Every other value breaks out of it. In Anthropic's inventory agent the test comes after the append, so even the last response, the one with the answer, lands in `messages`. Here `send()` is the helper that makes the API request:

```python
response = send()
messages.append({"role": "assistant", "content": response.content})
if response.stop_reason != "tool_use":
    break
```